A research agent on Claude Managed Agents accumulates charges in more than one way: it consumes tokens, it performs web searches, and its session keeps running over time. The platform adds up all three, and that metered total is the session's list cost. A session budget caps exactly this figure. The budget is platform-enforced, and its model requirement is simply that the model in use has a list price.